`anthropic_workspace`, `anthropic_service_account`, `anthropic_federation_rule`, and `anthropic_skill` are examples of Anthropic Terraform provider resources that accept `deletion_protection`, the argument that stops the provider from destroying or replacing a resource. Check a resource's page on the Terraform Registry to see whether it has the argument. Leaving it out gives this default:

```hcl
deletion_protection = true
```

The same default applies to resources that you import and to those created by an earlier provider build.